**Q: My fix for one failure in our Claude app touches the system prompt in three spots plus a tool description. Should I split it across four eval rounds?**

Keep it together if all four edits serve the same idea. A hill-climbing round tests one change, defined as one hypothesis about why cases fail, delivered in one patch that is kept or reverted whole. The number of places the patch touches doesn't matter.

What shouldn't share a round is unrelated fixes, so an edit aimed at a different failure waits for its own turn. There is a single exception: a breadth pass, which bundles fixes for gaps that are each too small for the eval to measure alone.